**`tool_use_id` in a text editor result**

`tool_use_id` is the field that ties a `tool_result` block to the `tool_use` block it answers, so its value matches that block's `id`. With the Claude API text editor tool, the application finishes a `str_replace` edit and then makes a new Messages API request. That request contains the previous messages, Claude's assistant turn with the `tool_use` block, and a user message such as:

```json
{
  "role": "user",
  "content": [
    {
      "type": "tool_result",
      "tool_use_id": "toolu_01PqRsTuVwXyZAbCdEfGh",
      "content": "Successfully replaced text at exactly one location."
    }
  ]
}
```

A brief confirmation like this one can serve as the `content`.